**`register.js` in a colors mod**

`register.js` is the JavaScript code file of a Claude Code colors mod for the Desktop app's Code tab (Claude Code v2.1.324 or later). It imports `makeColors` from `./make-colors.js`, takes `theme` from the result, and calls `$.theme.set` with it in a `session.start` hook:

```javascript
import { makeColors } from './make-colors.js'

const { theme } = makeColors({
  label: 'Paper',
  light: {
    gray: { anchors: { 'surface-0': '#efe6d3', 'text-primary': '#2a241d', 'text-muted': '#6a5f50' } },
  },
  dark: {
    gray: { anchors: { 'surface-0': '#1f1a15', 'text-primary': '#f0e7d7', 'text-muted': '#aca08d' } },
  },
})

export function register(on) {
  on('session.start', async ($, e, next) => {
    await $.theme.set({ colors: theme })
    return next(e)
  })
}
```